Engineers at a water utility have sketched a small proxy service for their maintenance-planning agent. Its whole job would be to notice a declined request and ask a different model instead. The agent runs on self-hosted Claude Managed Agents.

Before building the proxy, they should look at Model fallback. A fallback model is another model that takes over a request that was refused. On self-hosted Claude Managed Agents, the utility's own server can request such a model on the team's behalf, and Model fallback is the name of that capability. This option is described for the self-hosted setup, which is what the utility has.

The application should still recognize a refused turn. A refusal ends the turn and leaves the session idle, the `session.status_idle` event reports it, and `refusal` in either `stop_reason.type` or `stop_details.type` identifies it.